The tunnel client exemption, an option for a forward proxy that intercepts TLS on Claude Enterprise MCP tunnel traffic, removes `elm.relay.anthropic.com` and `maple.relay.anthropic.com` from interception. Scope it to the tunnel stack's egress addresses only. With that scope, inspection and Tenant Restrictions (network-level access control) continue to cover the other machines that use the proxy.